**Both `ANTHROPIC_API_KEY` and `ANTHROPIC_AUTH_TOKEN` exist in my CI environment. Which one does the `ant` CLI pick for IP allowlist calls?**

The key. When calling the Claude Admin API's IP allowlist endpoints (beta), the `ant` CLI and the Anthropic SDK look for an access token in `ANTHROPIC_AUTH_TOKEN` or a key in `ANTHROPIC_API_KEY`, and if both variables are set, they send the key. To authenticate with the token, remove the key from that job's environment:

```bash
unset ANTHROPIC_API_KEY
```

This matters most in a Claude Console organization, where replacing the allowlist calls for an access token. A CI job that inherits a key from shared settings would send that key even though you supplied a token for the update.